Someone returning after time away may want to catch up, and another user may ask for the latest on an account, project, topic or person. The Claude marketplace listing for Meeting Memory by Grain covers cases like these with a component that rebuilds the current state from Grain meetings held over time. The plugin calls that component where-things-stand.